An engineer writing a desktop chat client connects it to a Model Context Protocol (MCP) server with a dozen tools and several interactive screens. She has been keeping a hand-written table that says which screen belongs to which tool, and it breaks whenever the server changes.

MCP Apps provides that link itself. MCP Apps is the optional extension that lets MCP servers deliver interactive interfaces to hosts. In the design of SEP-1865 (created 2025-11-21), each screen is a UI resource, predeclared under the `ui://` URI scheme, and resource discovery works through metadata: a tool references its UI resource in its metadata.

Once the extension is negotiated with the server, her client can read a tool's metadata to find the associated `ui://` resource and drop the table. The current MCP specification and its changelog, not SEP-1865, are authoritative on the details.